**Turning a one-off check-in into a weekly meeting**

A head nurse scheduled a single staffing check-in and now wants it every week until summer. She was about to create each date separately.

The Claude for Outlook add-in (Pro, Max, Team, and Enterprise plans) can make the meeting repeat. She opens it for editing as the organizer and asks Claude, for example, "Make this weekly through the end of June". This works on a new invite, a saved meeting, or a whole series.

Before changing anything, Claude lists the pattern, dates, time, and time zone it will set and waits for her to allow the change. Even after she allows it, nothing is saved or sent until she clicks Save or Send in Outlook.

All-day events are not supported, so this would not work for a full-day training entry on her calendar.